`file.file_name` is a string in the Inference hooks file frame, which asks a Claude Enterprise organization's AI security server to allow or deny an upload (file checks are in beta). It holds the name the caller gave, or a name the upload route set in its place; `q2-report.docx` is an example. Long names can be cut, usually with the extension kept, so a rule shouldn't rely on the last characters before the extension.